**The Claude Desktop MSIX package for Claude for Government fleets**

The MSIX package is the Windows package for Claude Desktop in a Claude for Government fleet deployment. It is deployed machine-wide. To support the rollout, Anthropic publishes Intune scripts as well as an offline installer. The required device policy values, which go in machine policy on Windows, should be delivered before the package is installed.